Suppose the one stdio MCP server that Claude Code should accept is the server launched by `npx -y @modelcontextprotocol/server-filesystem`. Split that command line into an array with one element for the command and one for each argument, because the match is exact. Then place the array under `serverCommand` as an entry of `allowedMcpServers` in `settings.json`:

```json
{
  "allowedMcpServers": [
    { "serverCommand": ["npx", "-y", "@modelcontextprotocol/server-filesystem"] }
  ]
}
```